**Setting approval per tool on a managed MCP server**

An administrator of Claude Desktop in a third-party (3P) deployment may want one tool on a managed MCP server to run freely, another to need approval, and a third to be unavailable. Those three states are written as `"allow"`, `"ask"` and `"blocked"`, each paired with the tool's name exactly as the server lists it. The pairs go into `toolPolicy`, inside that server's entry in `managedMcpServers`. Here `example_tool` stands in for a real name:

```json
"toolPolicy": { "example_tool": "ask" }
```